**`CancelledNotificationParams` (MCP specification 2026-07-28)**

`CancelledNotificationParams` is the type that the Model Context Protocol (MCP) specification, version 2026-07-28, uses for the `params` object of a `notifications/cancelled` notification. It has three fields. `requestId`, of type `RequestId`, is required. `reason` is an optional string. `_meta` is optional, has the type `NotificationMetaObject`, and is inherited from `NotificationParams`.

```ts
interface CancelledNotificationParams {
  _meta?: NotificationMetaObject;
  requestId: RequestId;
  reason?: string;
}
```